**Surely the Console rolls our homepage back to the old one if Anthropic rejects the new homepage on our live Linked billing app?**

It doesn't roll anything back. On a Linked billing app (Claude Platform OAuth, in beta), a change takes effect when the Console saves it, and a rejected change stays in effect. The app's status becomes **Not approved**, and the restrictions from the review period continue. Only people on the app's **Test users** list can make new connections. The testing rules for spend caps also stay in force, so anyone who links has to set a monthly cap of $50 USD or less. Customers who linked earlier stay linked. You can't start a new review by editing the app again, so contact Anthropic support to request one.